**Q: Where do I set MCP tool search for a whole fleet of self-hosted sessions? Don't want to configure it per developer.**

Set it on the runner. In a Claude Code self-hosted environment (public beta, Team and Enterprise plans), the runner is the process you deploy to execute cloud sessions, and each session inherits that runner's environment. So define `ENABLE_TOOL_SEARCH` alongside the runner's other environment variables, such as in the container spec or service unit, and it governs MCP tool search in every session that runner spawns. Sessions are routed to an environment and can land on any of its runners, so give each runner the same setting.